**Changing an agent's instructions over time in Managed Agents**

*We tweak our system prompt a lot and sometimes add a skill. In Claude Managed Agents, which object do those edits belong to? And do I redefine it all for every run?*

Both edits belong to the agent config. That configuration holds four things: the agent's tools, its skills, its model and its system prompt. It is versioned, which suits a definition that changes often.

You don't redefine it per run, because the agent config is reusable. Each run is a session, and many sessions can draw on the same agent definition. Sandbox settings are kept apart from all this, in the environment config.